**Q: Can I go disease-first with Claude and ChEMBL? I'd like to see what's on the market for a condition and what's still in clinical development.**

Disease-first lookups are the job of `drug_search`, one of the tools in the ChEMBL connector for Claude. It finds both approved drugs and clinical candidates by therapeutic indication, meaning the condition a drug is intended to treat, and it uses MeSH disease terminology for those indications. The drugs come back with their development phase, approval dates and safety warnings, so you can tell marketed products from candidates. A prompt such as "What are all the approved drugs for treating hypertension? Show their mechanisms of action" starts from an indication in this way.